The Egnyte MCP server, as listed in the Claude marketplace, provides 24 tools. Six of them cover finding and retrieving content: `search`, `advanced_search`, `fetch`, `get_file_content`, `list_filesystem_by_path` and `get_download_url`. The remaining tools in the set handle other work, such as questions and summaries, uploads and organization, links, and comments.